"What should I check before release?" asks the only tester on a team that makes a wedding-speech drafting app. A developer is about to move the app to a newer Claude model, and the tester has no idea what an automated upgrade leaves unverified.

The developer is using `/claude-api migrate` in Claude Code, a subcommand of the bundled `claude-api` Agent Skill:

```text
/claude-api migrate this project to the latest Claude Opus model
```

While editing, the skill explains what it changes and why, which gives the team a reason for each edit. It finishes with a checklist of items that the developers should verify themselves. That list typically covers integration tests, prompts that control length, and new cost and rate limit baselines. For this app, the tester can start with the prompt that keeps speeches short.